A data analyst, Hamid, asks Claude in a Slack channel to pull figures from a vendor's API, and the request never arrives. A second attempt against a server on a private IP address fails too. Oddly, Claude's git pushes in the same channel work fine.

All three outcomes follow from how Claude Tag handles network traffic. Agent Proxy, which injects credentials at the network boundary, blocks any request that matches no credential, no domain entry, and nothing in the environment's network access. An admin can open up the vendor API by adding a connector or a domain entry for it. GitHub API requests and git operations are the exception to the blocking rule, because a separate GitHub proxy handles them. The private address is a different case: in an Anthropic-hosted environment, private IP ranges and cloud metadata endpoints stay blocked regardless.